**Keeping an MDM status at Installed while Claude Desktop updates itself**

For an MDM (device management tool) to go on showing Installed after Claude Desktop for Windows has updated itself, detection must accept the provisioned version or any higher one. A custom detection script does this by reading the version from:

```powershell
Get-AppxPackage -Name Claude
```

The rest of this setup, for Team or Enterprise administrators, is a one-time MSIX deployment through `Add-AppxProvisionedPackage` wrapped as a Win32 app, with no value set for the `disableAutoUpdates` policy.